**`introspection_endpoint` in authorization server metadata (MCP)**

`introspection_endpoint` is the metadata field in which an OAuth authorization server lists its token introspection endpoint, if it supports introspection as defined in RFC 7662. It matters to a Model Context Protocol (MCP) server whose authorization server issues opaque access tokens, because introspection lets the MCP server ask that authorization server about a token a client presented. When the authorization server has its own SDK or validation API, the MCP server should use that for its opaque tokens.